**Q: I flipped the Access switch for my workspace, but the CVP page in Claude Console says "1 of 2 workspaces active." Why isn't the second one working?**

Turning on the Access switch isn't always enough. A Claude Console workspace stays inactive for the Cyber Verification Program (CVP) until it meets the program's requirements, and that count shows how many workspaces currently do.

As an organization admin, open the Programs page, select your tier's card, and find the inactive workspace's row in the Workspaces table. Look for any cell that says "Not set," "Not met," or "Allowed." Select each such cell and follow the fix it gives you. Afterward, check the count of active workspaces again.